**Thinking starts after an upgrade from Opus 4.8 or 4.7**

An integration built for Opus 4.7 or Opus 4.8 that never mentioned thinking got none from those models. Pointing that unchanged Claude API code at Claude Opus 5 alters the behavior, because thinking is on by default there. The mode that runs is adaptive thinking, the form of extended thinking that can also be requested explicitly; on Claude Opus 5, an absent `thinking` field and the following field are equivalent:

```typescript
thinking: { type: "adaptive" },
```